Retention policy, as set for a Claude Enterprise organization, controls how long the Compliance API can serve chat, file and project content from claude.ai: the content is retained for as long as that policy allows. A chat becomes hard-deleted when the retention window expires or when it is deleted through the Compliance API itself. Hard-deleted chats are not retrievable, unlike chats that a user deletes in claude.ai, which remain listed.